**Case study: a job description that does need the web**

A developer has been creating Claude Managed Agents (beta) agents with `web_fetch` and `web_search` both disabled, as is appropriate for open-ended or general-purpose work. A new job arrives whose description reads: "Fetch these public release pages and summarize them." This job, as described, needs the web, so enabling a web tool is justified.

The two web tools are controlled separately in the `configs` array of the `agent_toolset_20260401` entry. The job lists its pages and asks for no searching, so the developer enables `web_fetch` and leaves `web_search` off:

```bash
curl -X POST https://api.anthropic.com/v1/agents \
  "${HEADERS[@]}" \
  -d '{
    "name": "Release Summarizer",
    "model": "claude-opus-5-6",
    "tools": [
      {
        "type": "agent_toolset_20260401",
        "default_config": { "enabled": true, "permission_policy": { "type": "auto" } },
        "configs": [
          { "name": "web_fetch", "enabled": true },
          { "name": "web_search", "enabled": false }
        ]
      }
    ]
  }'
```

`HEADERS` here is a bash array with four options: `-H "Content-Type: application/json"`, `-H "x-api-key: $ANTHROPIC_API_KEY"`, `-H "anthropic-version: 2026-10-21"` and `-H "anthropic-beta: managed-agents-2026-04-01"`.

The item that does the restricting is the `web_search` one: a `name` plus `"enabled": false` is all it takes to disable a tool. The other tools of the toolset need no items, because `"enabled": true` in `default_config` already turns them on and `configs` has to list only the exceptions.

The `auto` policy in the request means that a call can pause for approval. Unwatched runs should receive `deny`, and paused calls must not all be allowed.